**Our code imports `anthropic`, but only because another package pulls it in. We never list it ourselves. Must I add it to a manifest when upgrading to 1.x?**

You don't need to create one. When nothing in scope declares Anthropic's `anthropic` Python SDK, whether because it arrives transitively, as yours does, or because the code is a bare directory of scripts, the 0.x to 1.x upgrade changes the code and leaves manifests uninvented. Record the install command in your upgrade report instead.

A related shortcut applies if the project turns out to be on 1.x already: skip the version bump entirely and treat the remaining work as cleaning up call sites.